Engineers from three different companies have been trading emails about an idea for the Model Context Protocol (MCP), the open standard. Nobody wants to host the prototype in a rival's repository, and the idea is too rough for a formal proposal. SEP-2133, the Final-status MCP extensions proposal created 2025-01-21, defined a place for this stage: experimental extensions. An extension is an optional addition to the MCP specification, and an experimental one is an incubation pathway in which a Working Group or Interest Group discovers, prototypes and collaborates on the concept before a SEP, MCP's formal proposal document, is submitted. The pathway fits these engineers because it allows cross-company collaboration under neutral governance, with clear anti-trust protection and IP clarity. SEP-2133 records the design as accepted, and the current MCP specification holds the authoritative requirements.